Concert-goers see the wrong seat prices on a ticketing site, and nobody can tell whether the browser code or the server is at fault. The two halves are kept in different GitHub repositories. A developer considers copying both into one temporary repository so that an agent can compare them.

That copy is unnecessary with Claude Managed Agents, because one session can mount several GitHub repositories. Each repository is its own session resource with its own `mountPath`, the location where it is mounted. A typical layout looks like this:

| Repository | `mountPath` |
|---|---|
| `https://github.com/org/frontend` | `/workspace/frontend` |
| `https://github.com/org/backend` | `/workspace/backend` |

In the Anthropic Java SDK's beta API, every repository is described by a `BetaManagedAgentsGitHubRepositoryResourceParams` with `url`, `mountPath` and `authorizationToken`. To collect them in a list, the developer wraps each in `SessionCreateParams.Resource.ofGitHubRepository(...)`.